**Google Cloud has two flavors of Claude hosting and Bedrock has that bedrock-runtime variant. Does the bash tool skip any of those?**

None of them is skipped. Claude's bash tool, which lets Claude request shell commands for your application to run, is stable on both Google Cloud options and both Bedrock options. The full set of platforms where it has stable status:

- Claude API
- Amazon Bedrock
- Amazon Bedrock (bedrock-runtime)
- Claude Platform on AWS
- Claude Models on Google Cloud (Anthropic managed)
- Claude Models on Google Cloud (Google managed)
- Microsoft Foundry

The current tool version is `bash_20250124`. It's a client tool, so the bash session itself lives in your application.